**Cleanup that has to wait after an EFS storage change**

Shutting down a superseded key or bucket right after a change would take away something Anthropic still needs for stored data. A platform on Google Cloud therefore leaves its replaced key or bucket working up to its expiry. The same care applies to an end customer's resource after the data controls API (beta) replaces, removes, or turns it off: the holder keeps it functional in Google Cloud. Both obligations are part of Enterprise Frontier Safeguards (EFS), which is in beta.